Claude with the Function integration, also called the Function Health connector, is designed to help users better understand their healthcare journey and take ownership of it. It is not designed to provide medical advice, diagnoses, or treatment recommendations. Users of the integration should always consult their physician for medical decisions.